To keep using your own screen while Claude tests an iOS app, run the session in the desktop app rather than the terminal. A Claude Code CLI session gets to the iOS Simulator by way of computer use. On macOS, Claude Code Desktop skips that step, since Claude operates the simulator directly and no computer use is required. The running app appears in the iOS Simulator pane, which is in public beta.